Under pressure to close a ticket, a systems administrator is about to add several providers to a server's permitted list. A developer can't continue an old conversation there and sees `Resumed sessions need Amazon Bedrock's own address, which isn't set on the host.`

For this resume error in a Claude Desktop SSH remote session, the administrator should not widen `allowedProviders` in the host's managed settings unless a new session fails too. The test is to have the developer start a new session on the same host. If it works, the list stays as it is, and the fix lies with the launcher's address or the AWS endpoint variables in the SSH user's environment. If the new session also fails, the administrator adds the provider in use to `allowedProviders`, and adds no provider other than `bedrock` and `mantle`.